The owner of a two-person invoicing app worries that connecting her AWS account to Anthropic means handing over a view of her storage and servers. She wants to know what happens after she types the account number.

In Anthropic's Verification Portal, she clicks **Link account**, selects AWS, enters the 12-digit account ID and clicks **Next**. She also answers the question **Which kind of AWS account is this?** The portal then shows the setup for that account.

The setup gives Anthropic one role, named `AnthropicVerification`. Its only permission is to read its own definition. An AWS account admin runs the setup exactly as shown, since verification checks for exactly that setup. If the account is an AWS GovCloud (US) account or its associated standard account, she should contact her Anthropic account team before linking at all.